**How do I tell progress updates from reasoning blocks when both have type `thinking`? Do I need to look at position?**

Checking for text is enough. When a Claude Messages API request sets `thinking.display` to `"updates"` and sends the `thinking-display-updates-2026-08-18` beta (the setting is in beta), a supported model such as `claude-sonnet-5-5` returns its reasoning blocks empty. Only the progress updates, the short notes on what Claude found and what it does next, have text. The display rule is therefore to show every thinking block that has text and pass over the empty ones.

With the Anthropic Python SDK, where `response` is the result of `client.beta.messages.create`:

```python
for block in response.content:
    match block.type:
        case "thinking" if block.thinking:
            print(f"Update: {block.thinking}")
```

Keep rendering text blocks as well, because Claude can put a short remark there.